**The trade-off of a routing workflow**

A routing workflow costs more effort at the start than a single generic approach. Because it categorizes each request and sends it to a specialized pipeline, the developer of a Claude application has to build multiple pipelines instead of one. That upfront complexity is the price of the pattern. The return is significantly better results than those obtained by trying to handle every kind of request in the same generic way.